business-context-agent-brief is a skill in the Claude marketplace plugin Business Context Skills - Automations.app. It prepares a business context brief whose intended reader is an AI assistant. The plugin's listing says the brief is concise and scoped, and that it is put together using authorized facts, metric definitions and assumptions.